Nearly free versus about a third more per case: these were the two outcomes when a Claude app's per-case cost was broken down in one measurement. The negligible figure belonged to added prompt wording that prompted no action, and it depends on that wording being cached; uncached text does not get the same result. The large figure belonged to a single extra tool round, meaning one more tool call cycle within the case. Because this is one decomposition, developers should re-measure on their own eval.